**The footer PR badge in Claude Code 2.1.251**

The footer PR (pull request) badge changed its data source in Claude Code 2.1.251, dated August 28, 2026. On Bedrock, Vertex, and Foundry, and also when telemetry is off, it began calling the GitHub API directly in place of running `gh pr view`. The call went through one of three token sources:

```
gh auth token
GH_TOKEN
GITHUB_TOKEN
```